**Anthropic Java SDK 3.20.0**

Version 3.20.0 of the Anthropic Java SDK was released on 2026-12-10 with four features. It added support for Project tags in the Admin API. It let the usage and cost reports be filtered and grouped by claude.ai Project, and also by Project tag. Finally, it added `delivery_health.traces` to telemetry destinations, which were a beta resource in that release.